A freelance translator outside the United States finishes a close with Claude and notices that no tax preparation step was suggested, though a friend running a US shop was offered one. The difference is intended. In the month-end-prep skill of Anthropic's Small Business plugin, Step 9 offers `/tax-prep` only to US businesses.

With a Xero ledger, the skill tells Claude to use the organisation details read from Xero, namely base currency, country and financial year end, to decide whether the offer is made at all. `get_organisation_info` supplies the currency and country and `get_organisation_financial_year` supplies the year end. Claude reads them once at the start of the close when the business context lacks them. Because the translator's organisation is not in the US, Step 9 leaves the offer out.